**`SessionCreateParams` with one GitHub repository**

`SessionCreateParams.builder()` assembles a beta Claude Managed Agents session in the Java SDK, including a single mounted GitHub repository. In the pattern below, `.agent(...)` and `.environmentId(...)` reference an existing agent and environment, `.asyncTools(...)` receives a `BetaManagedAgentsSessionAsyncToolsEnabledParams`, `.addVaultId(...)` attaches the vault that stores the GitHub MCP credential, and `.addResource(...)` mounts the repository.

```java
var session = client.beta().sessions().create(SessionCreateParams.builder()
    .agent(agent.id())
    .environmentId(environment.id())
    .asyncTools(BetaManagedAgentsSessionAsyncToolsEnabledParams.builder().build())
    .addVaultId(vault.id())
    .addResource(BetaManagedAgentsGitHubRepositoryResourceParams.builder()
        .url("https://github.com/org/repo")
        .mountPath("/workspace/repo")
        .authorizationToken("ghp_your_github_token")
        .build())
    .build());
```